If you deployed a Claude Enterprise MCP tunnel stack with Kustomize, `kubectl apply`, or Argo CD and a removal step offers nothing specific to your tool, the Helm instructions are the ones that apply. Those commands assume a `values.yaml` file and an install called `mcp-tunnel`, so swap in your own install name everywhere if it differs. With Docker Compose, change into the install's deployment directory before running a command. A step that states a different rule overrides these defaults.